**Worked example: planning a Docker Compose host for dynamic workflows**

An operator runs a self-hosted Claude Managed Agents server with Docker Compose. One agent reviews hundreds of documents through dynamic workflows (beta): it writes a script that starts one agent per document, and the server executes the script in the background as a workflow run. The deployment uses the Files API, and `scheduler.max_concurrent_turns` has never been changed.

**What is the peak load?** The default setting caps a server at 128 workflow agents running at one time. The server's 128 other turns are counted separately, so the workflow agents add to that work.

**Does the heavier sizing apply?** The operator finds that the review runs often come near the 128-agent mark. That is the case for which each server should get 4 vCPUs and 8 GiB of memory.

**How much memory in total?** Using the Files API calls for one more GiB:

- Base memory: 8 GiB
- Files API: 1 GiB
- Total: 9 GiB, alongside 4 vCPUs

**Where is it applied?** With Docker Compose, the thing to size is the host machine, so the operator picks a host that gives the server 4 vCPUs and 9 GiB. Had the same server been on Kubernetes, the operator would have set `requests.cpu` and `limits.memory` under `server.resources` in the server values file.

Separately from host size, the operator can let fewer agents work at once by lowering `workflows.max_live_threads_per_run` for each new run and `workflows.max_live_threads` for all of a session's runs, in the settings file.